Noor maintains the dashboards for an engineering department. She wants Claude Code usage charts and a searchable record of gateway events, and she wonders whether she has to request either one from Anthropic.

Claude apps gateway sends neither to Anthropic, and both arrive in systems that she runs:

| Data | Path |
| - | - |
| Telemetry (OTLP metrics, plus opt-in logs and traces) | CLI → gateway → your collector |
| Audit log | Gateway stderr → your aggregator |

For charts, Noor reads the metrics that reach her OTLP collector through the gateway. Logs and traces are opt-in, so they arrive only after being turned on. For the audit log, she has her log aggregator pick up the gateway's stderr.

This describes what the gateway sends. Before a developer's first sign-in, the Claude Code CLI itself still sends startup events to Anthropic unless `DISABLE_TELEMETRY` is delivered in client-side managed settings.